**Does ABC Legal use agents to check court dates or to line up attorneys for hearings?**

It does both, with two separate agents. ABC Legal's job-verification agent checks every incoming job against the courts. It navigates a court website in a browser, confirms that the hearing or case is filed appropriately and is actually occurring on the stated date, and then adjusts the job based on what it found, flagging jurisdictions, courts and statute-of-limitations timeframes. The Attorney Coverage Agent works ABC Legal's network of attorneys to get hearings covered. It checks availability, emails attorneys, and reads their replies about availability and pricing so that a coordinator can confirm coverage.